**Q: Can't find a streaming tool runner in Claude's Rust SDK. I'd settle for the non-streaming one, like PHP has. Where is it?**

There isn't one. The Rust SDK has no tool runner, streaming or otherwise, which makes it a different case from PHP, where the runner exists and only streaming is currently unavailable. The tool runner is a beta helper in the Python, TypeScript, C#, Go, Java, PHP and Ruby SDKs that runs tools when Claude calls them, handles the request/response cycle and manages conversation state.

In Rust, use the manual tool-use loop instead. Your code handles the tool calls, tool results and conversation management itself: it parses Claude's `tool_use` blocks, runs the tools and formats the `tool_result` responses.